Where does the receipt show up? An engineer for a furniture shop's product-description generator keeps listing the folder where her team saved its answer to Anthropic's investigation request, hoping that an acknowledgment file will appear beside it.

She is watching the wrong prefix. In the Enterprise Frontier Safeguards beta, the request is a Safety Case, stored as a JSON file under `review-cases/` in the Case bucket, while the team's response file sits under `review-responses/`. (These are Amazon S3 paths; a Google Cloud Storage bucket set up with the Claude Console's Terraform file puts an organization ID folder first.) When Anthropic reads a valid response, it rewrites the Safety Case file with `status.type` set to `closed`.

Her script should download the Safety Case file again about a day after responding, since an earlier copy won't show the change. Once `status.type` is `closed`, it reads `status.reason` in that same file.